Switching a harness from relaying new user comments as system messages to placing them after the last `tool_result` raises a fair worry about losing Claude's earlier reasoning. Neither form touches what was already sent: a trailing `text` block in the new `user` message and a mid-conversation system message are each added at the end of the history. The decision can rest on who is speaking, with user words in the `text` block and harness notices in the system message on Claude Sonnet 5.5 and Claude Haiku 5.5. Either form leaves the preserved-thinking check unaffected.